**Repairing the setup of a Claude Enterprise MCP tunnel**

*I assumed setup for a Claude Enterprise MCP tunnel was a one-shot thing. Ours needs fixing, and there's a certificate authority on the tunnel that nothing uses. Are we stuck with both problems?*

No. Setup repairs include running setup again and revoking an unused certificate authority (CA), the credential that signs your proxy's server certificate. Both are covered at https://platform.claude.com/docs/en/agents-and-tools/mcp-tunnels/claude-enterprise/repairs.

The unused CA matters because a tunnel holds at most 2 CAs, and every CA certificate that isn't revoked counts, even an expired one. At that limit, claude.ai shows "Limit of 2 certificates reached", or setup fails. The stack's setup component uses a setup token to add, view, and revoke the tunnel's CAs. An Owner or Primary Owner creates that token in claude.ai, with a lifetime of 1 or 7 days.